**How to delete an External Storage with curl**

These steps use the Claude API's Delete External Storage endpoint, a beta organization endpoint at `DELETE /v1/organizations/external_storage/{external_storage_id}`.

1. Put the ID of the storage in the shell variable `EXTERNAL_STORAGE_ID` and your API key in `ANTHROPIC_API_KEY`.

2. Choose the headers. The endpoint accepts `anthropic-version`, an optional string, and `anthropic-beta`, an array of AnthropicBeta values. The request below sends `2026-10-21` for the first and `efs-2026-10-01` for the second. The API key travels as a bearer token in the `Authorization` header.

3. Send the request:

```bash
curl https://api.anthropic.com/v1/organizations/external_storage/$EXTERNAL_STORAGE_ID \
    -X DELETE \
    -H 'anthropic-version: 2026-10-21' \
    -H 'anthropic-beta: efs-2026-10-01' \
    -H "Authorization: Bearer $ANTHROPIC_API_KEY"
```

4. Read the reply. Success is HTTP 200 with a `BetaDeletedExternalStorage` object:

```json
{
  "id": "estrg_01SDCCSbTxrXDpWc1phhtcfK",
  "external_storage_id": "estrg_01SDCCSbTxrXDpWc1phhtcfK",
  "type": "external_storage_deleted"
}
```

The object has three fields. Its `type` is always `"external_storage_deleted"`, and both `external_storage_id` and `id` name the storage that was deleted. Read `external_storage_id`, because `id` is deprecated.

5. If the status is 400 instead, read the message, which says what to do next. Only storage that is pending configuration, available, or active but never attached is deleted at once, and only when no Enterprise Frontier Safeguards workspace policy lists it. On `draining` storage, the 400 can mean that your request started a removal that can't be undone.